# Timeline: How Delight.ai's Agents and Engineering Changed

Clara Park, a software engineer on Sendbird's AI/ML team, gave Anthropic this history of Delight.ai's customer support agents and of her team's adoption of Claude Code. She dated only the engineering milestones, and those by month.

## The agents

- **Early on.** The agents were plain RAG chatbots.
- **The "deflection era."** Across the industry, the aim became keeping tickets away from human agents, with AI resolving the simple ones.
- **Full-lifecycle agents.** Models improved at tool calling, longer context, and multi-step reasoning, and Delight.ai's agents came to cover a request from start to finish. In Park's example, one conversation takes care of a plan change, an overcharge from the previous month, and a payment method update.

## The engineering team

- **Before Claude Code.** Park could get through one or two tickets a day. She took architectural decisions straight to her manager or a senior engineer.
- **November.** The team adopted Claude Code. In the early part of that month it created around 700 pull requests (PRs) and merged around 600 each week.
- **By May.** Weekly counts were closer to 1.6K PRs created and 1.3K merged, which Park summarized as roughly double. She noted that this aligned with growth in the team's Claude Code token usage.
- **At the time of the interview.** Park said the main change in her own day was volume, since she can hand something to Claude Code, step away, and come back once it is finished. She also works through architecture with Claude Code first, so the options are already on the table when she talks to senior colleagues.